**Q: Where in the Aqua workflow do containers and hosting get decided?**

Those decisions belong to `aqua-deploy`, which is stage 2 of AQUA (AI-powered Quality & Unified Application Engineering), the staged workflow in the Aqua plugin on the Claude plugin marketplace. The listing labels this stage "containerization and deployment setup." It decides whether the app runs in Docker, so Docker is a choice made at this point in the workflow. It also decides where the app will be hosted and how. Besides making those decisions, `aqua-deploy` collects access to the hosting accounts.